A backend developer has been asked to add Claude to her company's product. She has never called a language model from code and wants to know where to begin and what to study next.

Anthropic's GitHub repository anthropics/courses holds five educational courses and suggests taking them in this order:

1. Anthropic API fundamentals, on the essentials of the Claude SDK: getting an API key, model parameters, multimodal prompts and streaming responses.
2. Prompt engineering interactive tutorial, a step-by-step guide to key prompting techniques.
3. Real world prompting, on putting those techniques into complex, real world prompts.
4. Prompt evaluations, on writing production evaluations that measure prompt quality.
5. Tool use, on implementing tool use in workflows with Claude.

She starts with Anthropic API fundamentals, which covers the key and the SDK, and reaches Tool use last.